Ingrid runs a runner directly on a bare Linux host, where an init process adopts orphans. After an emergency forced exit, she found that her end-of-session backup script sometimes died partway through, right when it printed a progress line.

Her script is the `post-session` hook of a Claude Code self-hosted runner (public beta on Team and Enterprise plans). When the runner is force-exited on such a host, nothing signals a mid-run hook, so it finishes on its own but unsupervised. Its timeout no longer applies, and a write to the closed log pipe can kill it with `SIGPIPE`. A hook that must survive a forced exit there should redirect its own output to a file:

```bash
exec >>/var/log/post-session.log 2>&1
```

The runner's supervision ends once a hook's stdio closes. Redirecting doesn't help when the runner is a container's PID 1 or runs under systemd's default `KillMode=control-group`, where a forced exit is fatal to the hook.